**Cloud provider authentication for Claude Code teams**

Cloud provider authentication is the way to set up a team with Claude Code on Amazon Bedrock, Google Cloud's Agent Platform or Microsoft Foundry. The administrator begins by following the setup for the chosen provider. Next, the administrator gives users two things: the environment variables to set and instructions for generating cloud credentials. Finally, each user installs Claude Code. The required environment variables are set before running `claude`.